A learner who uses an AI assistant other than Claude.ai can still do the hands-on practice, because any assistant is suitable even though the examples are shown in Claude.ai. Having access to some AI tool is a recommendation for taking the Claude Academy course "AI Fluency for creative work".